Claude Startups credits, from Anthropic's program for early-stage founders, apply to the first-party Claude API through Claude Console. That is the only place they work. Anthropic states that they can't be used on AWS, Google Cloud, Azure, or other third-party platforms, so a startup that wants to spend them must use the Claude API directly through Claude Console.